**A coding agent for the desktop app, the terminal, or an IDE**

Some developers spend the day at a command line, some stay inside an integrated development environment (IDE), and some prefer a desktop application. Each of these people can use Anthropic's agent that reads repositories, edits files and runs commands. That agent is Claude Code. Desktop users find it built into Claude Desktop, command-line users run it in their terminal, and editor users run it in their IDE, provided that IDE is a supported one.